# How to gate background compaction behind a per-platform allowlist

A product that ships to several clouds can check model support before it turns on background compaction, the beta Messages API feature that summarizes a conversation while new turns keep arriving. This Python lookup covers four platforms. Its strings are display names for the application's own use, not model IDs.

```python
FABLE = {"Fable 5.2", "Fable 5.1", "Fable 5"}
OPUS = {"Opus 5.6", "Opus 5.5", "Opus 5", "Opus 4.8", "Opus 4.7", "Opus 4.6"}
SONNET = {"Sonnet 5.6", "Sonnet 5.5", "Sonnet 5", "Sonnet 4.6"}
HAIKU = {"Haiku 5.5"}
MYTHOS = {"Mythos 5.2", "Mythos 5.1", "Mythos 5"}

NON_MYTHOS = FABLE | OPUS | SONNET | HAIKU

LISTED = {
    "claude_platform_on_aws": NON_MYTHOS,
    "google_cloud_google_managed": NON_MYTHOS | MYTHOS,
    "foundry_hosted_on_anthropic": NON_MYTHOS | MYTHOS,
    "foundry_hosted_on_azure": {
        "Opus 5.5", "Opus 5", "Opus 4.8",
        "Sonnet 5.6", "Sonnet 5.5", "Sonnet 5", "Haiku 5.5",
    },
}

def can_compact_in_background(platform, model):
    return model in LISTED[platform]
```

**Start from Claude Platform on AWS.** Its list is every Claude Fable, Opus, Sonnet and Haiku model named above, and it contains no Claude Mythos model.

**Reuse one set for two platforms.** Claude Models on Google Cloud (Google managed) and Microsoft Foundry (hosted on Anthropic) have identical support. They match the Claude API's list apart from Claude Mythos Preview, which is why `MYTHOS` leaves Preview out.

**Write the Azure entry by hand.** Microsoft Foundry (hosted on Azure) lists seven models, fewer than any other platform. Whole families are missing (Fable and Mythos), and so are Claude Opus 5.6, Opus 4.7, Opus 4.6 and Sonnet 4.6. Claude Sonnet 5.6 is present.

**Key Foundry by hosting.** A single "foundry" key would give wrong answers: Claude Fable 5.2 returns `True` for Anthropic hosting and `False` for Azure hosting.

A `True` result means the model is listed in beta status, so requests still need the `compact-2026-09-04` beta.